**`^4.0.0` as an SDK minimum in January 2026**

A developer using the SDK covered by the Claude Code release notes needs to know which peer dependency versions it expects. An [SDK] entry under version 2.1.0 on January 7, 2026, repeated under 2.1.2 on January 9, 2026, set a new minimum of `^4.0.0`. The peer dependency that this minimum applied to was zod.

```
^4.0.0
```